Whether AWS credentials are temporary or long-term decides one detail of a hand-written cURL call to Claude Platform on AWS. Credentials from an IAM role, SSO or STS are temporary and require an extra header, `x-amz-security-token`. A long-term IAM user's credentials should be sent without it. Developers using an SDK client, such as Python's `AnthropicAWS` (beta), skip this decision because the client acts on the credential source.